A procurement analyst at a large manufacturer is vetting a tool that the company's engineers want for working with APIs, and she needs to know how widely it is used and whose AI sits inside it. The tool is Postman. Anthropic's customer case study on Postman reports that more than 40 million developers and 500,000 organizations use it to build, test, and manage APIs, and that those organizations include 98% of the Fortune 500.

For her vendor file, the case study also gives the basics. Postman is a medium-sized software company located in North America. The Anthropic product it uses is the Claude Platform, and AWS is listed as the partner. Claude models power Agent Mode, which is Postman's AI assistant for automating API workflows.